**Q: I'm comparing clouds for our architecture review. Which of the Anthropic Java SDK's platform backends should I mark as beta?**

Mark two of them. The first is `AwsBackend`, for Claude Platform on AWS, from `com.anthropic:anthropic-java-aws`. The second is `GoogleCloudBackend`, for Claude Models on Google Cloud (Anthropic managed), from `com.anthropic:anthropic-java-google-cloud`.

Similar names make it easy to label the wrong rows. The Amazon Bedrock classes, `BedrockBackend` and `BedrockMantleBackend`, are separate from `AwsBackend`. Likewise `VertexBackend`, for the Google managed offering on Google Cloud, is separate from `GoogleCloudBackend`. Those three classes and `FoundryBackend` (Microsoft Foundry) don't carry the beta label.